Claude Code is Anthropic's agentic coding tool. One way to use it is Claude Code on the web, which is found at claude.ai/code and runs Claude Code sessions on cloud infrastructure that Anthropic manages. Claude Code on the web is also where routines live: saved configurations made of a prompt, one or more repositories, and connectors, which can run unattended.